**`--bare` and `--interactive` in `claude plugin eval init`**

`--bare` makes `claude plugin eval init` skip its authoring interview and write a blank `prompt.md` and `graders/criteria.md` for the case `<name>`. Running without a terminal also produces a blank single-case template. In both situations the `name` argument is required. `-i, --interactive` does the reverse: it requires the interview and fails without a terminal instead of writing a template. Requires Claude Code v2.1.269 or later.

```bash
claude plugin eval init my-case --bare
```